Prompt text can be missing from one device's Cowork OpenTelemetry events even though a Team or Enterprise admin ticked **User prompts** and **Tool inputs**. That happens when the device policy lists just `toolDetails`: sessions running there send tool inputs without prompts. The rule is that a session following both the **Content capture** checkboxes and the `otlpContentCapture` key carries only their overlap when both are set. With just one of the two set, that one determines the content.